**Q: I set `"defaultShell": "powershell"` in Claude Code, yet my `!` commands still run in Bash. I figured a wrong value would at least fail loudly. What am I missing?**

Most likely the PowerShell tool is off. In Claude Code, `"defaultShell": "powershell"` takes effect only while that tool is on, and you turn it on by setting this variable:

```text
CLAUDE_CODE_USE_POWERSHELL_TOOL=1
```

When the shell you name isn't available, Claude Code switches to the other one. With the PowerShell tool off, `"powershell"` falls back to Bash, which matches what you are seeing. The fallback runs in the other direction as well: `"bash"` falls back to PowerShell when Bash isn't installed.